**Which models can do keep-tail compaction on the Claude API itself? Mythos Preview too?**

Claude Mythos Preview is included, and the Claude API is the only platform that lists it for this feature. Keep-tail compaction (summarizing older turns while keeping recent turns word for word) is in beta on the Claude API's Messages API with the header `compact-2026-09-04`. The supported models are:

- Claude Fable 5.2, 5.1 and 5
- Claude Mythos 5.2, 5.1 and 5, plus Claude Mythos Preview
- Claude Opus 5.6, 5.5, 5, 4.8, 4.7 and 4.6
- Claude Sonnet 5.6, 5.5, 5 and 4.6
- Claude Haiku 5.5

That makes 18 models in total.